**Q: How do I create an address book in Zoom Contact Center, and how do I change or remove it afterwards?**

A: Send a POST to `/contact_center/address_books`, which is the `createAddressBook` operation. A GET on the same path is `listAddressBooks` and lists the address books. Once you have an address book's ID, the path with `{addressBookId}` handles that single address book: GET reads it, PATCH updates it and DELETE removes it. The Zoom plugin for Claude lists these five operations in its Contact Center reference, under the base URL `https://api.zoom.us/v2`:

```
GET    /contact_center/address_books                  listAddressBooks
POST   /contact_center/address_books                  createAddressBook
GET    /contact_center/address_books/{addressBookId}  getAddressBook
PATCH  /contact_center/address_books/{addressBookId}  updateAddressBook
DELETE /contact_center/address_books/{addressBookId}  deleteAddressBook
```